A solo founder receives user feedback around the clock and wants it picked up, fixed and checked while he works on other things. He needs to know which parts of Claude Code to combine.

In its June 30, 2026 article on loops, the Claude Code team described composing a proactive loop, one that runs with no human in real time, from four pieces:

1. `/schedule`, then in research preview, runs a routine that checks for new reports.
2. `/goal` defines what done looks like, and skills document how to verify it.
3. Dynamic workflows, also in research preview, orchestrate agents that triage each report, fix it, and review the fix.
4. Auto mode lets the routine run without stopping to ask for permission.

Between them, the pieces supply the trigger, the stop condition, the coordination of agents, and unattended running.